Which companies in a vertical (an industry sector) are growing fast or shrinking, and which are its top employers? Those questions, together with the sector's top priorities, IT spend and outsourcing vendors, fall under what Draup terms "Industry views". Business-to-business sellers reach these views by asking about an industry through Draup for Sales, a Claude marketplace plugin that draws on Draup's proprietary data.